**Q: My days are email, slides and spreadsheets, and I've never written a line of code. I assume Claude Cowork needs some programming, or at least knowing how AI agents get built?**

A: It needs neither, according to Austin Lau, growth marketing lead at Anthropic. In his June 3, 2026 article he wrote that you don't need to know how to code, and you don't need to know what an "agent" is or how to build one. He described Claude Cowork as meant for non-technical knowledge work: emails, decks, spreadsheets, docs, meetings and requests to pull together a summary. His comparison was that anyone who has copied prompts into an AI chat tab and copied answers back out already knows how to use it: "It's that, minus the copy-pasting."